A tutoring app reads photos of geometry worksheets, reasons through each problem and returns a JSON grade. Its developer is moving from Claude Sonnet 5 to Claude Sonnet 5.5 and wonders whether the existing prompt needs another look.

Claude Platform's "Prompting Claude Sonnet 5.5" guide covers differences from Claude Sonnet 5 in these areas:

- effort calibration
- initiative and scope
- running without up-front thinking
- JSON output on reasoning tasks
- user-facing progress updates
- tool use in chat
- mid-turn user messages
- verification on coding tasks
- tool-call handling
- complex visual inputs
- safeguard refusals

Two entries line up with the app: JSON output on reasoning tasks for the grading format, and complex visual inputs for the worksheet photos. A model-specific guide says where that model behaves differently and what to change in a prompt, so the developer reads it before Anthropic's general prompting techniques.